Validating what an upstream API returns and discarding fields that were never declared happen in one step in Anthropic's mcp-builder example server for MCP (Model Context Protocol) TypeScript SDK v2. The response is typed `unknown` until a Zod schema parses it:

```typescript
const raw = await apiRequest<unknown>("users/search", { q: query, limit, offset }, ctx.mcpReq.signal);
const data = UserPageSchema.parse(raw);
```

The single-user tool does the same with `UserSchema.parse(raw)`. For compile-time typing, the example writes `type User = z.infer<typeof UserSchema>`, so both the runtime check and the TypeScript type come from `UserSchema`.